The MCP Progressive Disclosure Working Group states that it will not try to find consensus early on about how Model Context Protocol (MCP) primitives should be organized. It aims instead to document the trade-offs, based on feedback from real-world experience. The group also solicits deployment experiences and feedback from the users of its extensions, and uses that input to prioritize feature development and changes.